Alerting systems, deploy hooks, internal tools and anything else able to make an HTTP request can start work in Claude Code. The caller POSTs a message to an endpoint and gets back a session URL; the endpoint and an auth token are issued separately for each routine. Routines, introduced in research preview on April 14, 2026, are automations configured once, and those triggered this way are API routines.